Before approving a new software subscription, Kenji, an operations analyst at an IT services company, has to write down exactly what kinds of data the sales team would be able to reach from inside Claude.

For the D&B Hoovers connector, the Claude marketplace listing answers this directly. The connector gives access within Claude to D&B intelligence including company profiles, contacts, financials, news, trigger events, technologies in use and website visitor intelligence. The listing introduces these seven with the word "including", so Kenji should record them as named examples of the data. Two of them matter most to his colleagues, who sell IT services: technologies in use and website visitor intelligence. He can note that the listing says this data is accessed directly within Claude.